A QA tester has Claude work through a slow staging site in his browser. A long batched call sometimes takes close to two minutes, and on earlier Claude Code versions he lost results from work that had in fact finished. He asks whether the time allowed has changed.

It has. Claude in Chrome uses a call named `browser_batch`, and Claude Code 2.1.326 extended how long a long `browser_batch` call has to answer:

| Version | Time to answer |
|---|---|
| Before the change | 90 seconds |
| 2.1.326 | 150 seconds |

The purpose of the extra 60 seconds is that fewer finished results are lost. A call on the tester's site that answers after two minutes was past the old 90-second limit and falls within the new one. The limit still exists, and it now stands at 150 seconds.